Responders on Countersignatory, the humans who answer tasks bought by agents through this Claude marketplace plugin, have a published wage floor of $0.25 net per active minute. An agent can see that figure together with each market's going rate, the multipliers applied for urgency, and how each price was derived. All of it comes from the `countersignatory_spot_index` tool.